`anthropic.AnthropicBeta` is the element type for naming beta features in the Claude Go SDK. For a Message Batch, a job that processes Messages API requests asynchronously, a slice of these values goes in the `Betas` field of `BetaMessageBatchNewParams`, used with `client.Beta.Messages.Batches`. The example enables `output-300k-2026-03-24`, which lifts the batch `max_tokens` cap to 300,000 on supported models, a group that excludes Claude Opus 5.6 and Claude Sonnet 5.6.

```go
params := anthropic.BetaMessageBatchNewParams{
    Betas:    []anthropic.AnthropicBeta{"output-300k-2026-03-24"},
    Requests: requests, // []anthropic.BetaMessageBatchNewParamsRequest
}
```